**Where do I set the scope and lifetime for federated CI tokens? On the service account?**

*I assumed so, but I'm not sure. Python, Claude Platform.*

They go on the federation rule. In workload identity federation, a rule maps tokens from an issuer to a service account and carries the workspace, OAuth scope and token lifetime. Creating one through the Admin API requires an `org:admin` OAuth token, as API keys are rejected. Below, `issuer` and `sa` are the issuer and service account created earlier:

```python
client.beta.organization.federation.rules.create(
    name="gha-deploy",
    issuer_id=issuer.id,
    match={...},  # audience and claims to match
    target={"type": "service_account", "service_account_id": sa.id},
    workspace_id="wrkspc_...",
    oauth_scope="workspace:developer",
    token_lifetime_seconds=600,
)
```

This example uses the `workspace:developer` scope and a 600-second lifetime. The method needs an SDK release from August 26, 2026 or later.